# Worked Example: One Turn Under `computer_toolset_20260801`

`computer_toolset_20260801` is the most recent shape of Anthropic's computer use tool, as described in the README of the Anthropic Computer Use Demo. It is a toolset, in which each computer action is a separate member tool. Suppose a model that supports it issues two member calls in one turn: a click, then a screenshot.

**The calls.**

| | First call | Second call |
|---|---|---|
| `tool_use.name` | `left_click` | `screenshot` |
| Marker on the block | `toolset_name: "computer"` | `toolset_name: "computer"` |
| Input | The parameters of `left_click` | The parameters of `screenshot` |

Neither input includes an `action` discriminator. The tool name already identifies the action, because the model calls each one as its own tool.

**Execution.** Member calls in a turn run one after another. The click goes first. If it succeeds, the screenshot follows. If the click fails, the sequence stops at that first failure and the screenshot does not run.

**The results.** Any `tool_result` that answers a member call has to carry the same `toolset_name` as the call, which here is `"computer"`.

**A change of target.** Now suppose the click is aimed at a button that accepts cookies. The shape of the call stays the same, but the README's safety advice applies. It suggests asking a human to confirm any task requiring affirmative consent, and it names accepting cookies alongside executing financial transactions and agreeing to terms of service. The same suggestion covers decisions that may result in meaningful real-world consequences. If this agent were part of a developer's own product, the README also asks that end users be told of the relevant risks and give their consent before computer use is enabled.